A wedding-planning agent on the Claude API chats with couples over many turns about venues and budgets. To cut waiting, the developer halves its reply length and replays saved conversations, feeding in the same recorded customer messages whatever the agent says. Seconds per reply drop, and the change looks safe.

That test can't see the main risk. In a multi-turn agent, shorter replies change what the user sees, and so can change what happens next. A couple given a terse venue list might ask a follow-up question that the longer reply would have answered, adding a turn. Recorded messages stay fixed and hide any such effect. The measurement has to run on an eval, a scored test set, whose user turns respond to the agent's replies. With that in place, the developer can compare both reply lengths on how whole conversations unfold.